**Decision record: a hosting platform for a Claude Mythos 5.2 desktop agent**

*Context.* A team has built an agent that operates desktop software through the computer use tool on the Messages API. The agent was tuned on Claude Mythos 5.2, and an older Claude Mythos 5 configuration must keep working as a comparison baseline.

*Options examined.*

| Platform | Mythos 5.2 | Mythos 5 |
| --- | --- | --- |
| Claude API | Available | Available |
| Google Cloud (Anthropic managed or Google managed) | Available | Available |
| Microsoft Foundry (hosted on Anthropic) | Available | Available |
| Amazon Bedrock (bedrock-runtime) | Available | Not listed |
| Amazon Bedrock | Not listed | Available |
| Claude Platform on AWS | Not listed | Not listed |
| Microsoft Foundry (hosted on Azure) | Not listed | Not listed |

*Rejected.* Claude Platform on AWS carries no Mythos model for computer use; it offers Claude Fable 5.2, 5.1 and 5, Opus 5.6, 5.5, 5 and 4.8, Sonnet 5.6, 5.5 and 5, and Haiku 5.5. Foundry hosted on Azure lacks Mythos, Fable and Opus 5.6, leaving Opus 5.5, 5 and 4.8, Sonnet 5.6, 5.5 and 5, and Haiku 5.5 as available models. Each Bedrock offering meets half the requirement. Both do list Mythos 5.1, and bedrock-runtime also has Fable 5.2, Opus 5.6 and Sonnet 5.6, which Amazon Bedrock lacks.

*Decision.* The team chooses among the platforms in the first three rows. They share the widest list of available models: Claude Fable 5.2, 5.1 and 5, Mythos 5.2, 5.1 and 5, Opus 5.6, 5.5, 5 and 4.8, Sonnet 5.6, 5.5 and 5, and Haiku 5.5.